**Accidental change or intended change to a thread's settings**

When a setting that must stay constant differs between requests of a server-held Claude conversation, decide whether the difference was meant. If it was an accident, such as a continue request that omitted the top-level `cache_control` sent on earlier requests, restore the field to match. If the new setting is wanted, open a new thread with a create request. Those are the two remedies in message threads (Messages API beta, header `message-threads-2026-08-12`) for the 400 whose `error_code` is `thread_fingerprint_mismatch`.